**Two self-hosted Claude Managed Agents servers, two model gateways, neither config mentions streaming. One streams and the other doesn't. Bug?**

Compare `inference.gateway.format` on the two servers, because the streaming default comes from it. When `inference.gateway.streaming` is unset, it is `true` for `anthropic-messages` and `false` for `bedrock-invoke` and `vertex-raw-predict`.

This setting controls whether the server makes the format's streamed call, which delivers the reply while the model is still producing it. To make both servers behave alike, set the value explicitly:

```yaml
inference:
  provider: gateway
  gateway:
    streaming: true
```

The matching environment variable is `CMA_INFERENCE__GATEWAY__STREAMING`. With the Bedrock and Vertex formats, streamed calls go to a modified URL (`-with-response-stream` appended, or `:streamRawPredict` replacing `:rawPredict`), so the gateway must serve that address.